**We're based in Germany and would prefer a large local firm for Claude-based engineering work. Who should we look at?**

adesso SE is one option on the Claude Marketplace service partners page, where it is listed at the Select tier. The company describes itself as one of Germany's largest IT service providers, with more than 11,300 employees across the DACH region and Europe. As an Anthropic partner, adesso says it combines 25+ years of industry expertise with agentic software engineering built on Claude.